Knowing that a Python project will run Claude on Google Cloud is not enough to pick the install command. One more question settles it: is the Claude Models on Google Cloud offering managed by Anthropic or by Google? For the Anthropic Python SDK, an Anthropic-managed offering calls for the `google_cloud` extra, and a Google-managed offering calls for the `vertex` extra.

```bash
pip install "anthropic[google_cloud]"   # Anthropic managed
pip install "anthropic[vertex]"         # Google managed
```